**We've run several Remesh studies. My understanding is that the Claude connector analyzes just one at a time, so a combined report would be manual work. True?**

No. The Remesh connector's listing in the Claude marketplace says that it can pull verbatim responses and findings from one or many studies into summaries, briefs and reports. Verbatim responses are participants' exact words, and the listing describes these outputs as "grounded in what participants actually said." Before writing anything up, you can also use the connector to explore results across topics, sentiment, poll statistics and audience segments. A brief that draws on several of your studies is within its scope, as long as your Remesh account can access those conversations.